Late in drafting, a protocol writer sees the enrollment calculation end in an error, and she still needs a participant count for the draft. The clinical-trial-protocol skill in Anthropic's anthropics/healthcare repository has a fallback for a failed sample size calculator script. Claude switches to a pattern-based approach: it looks at the similar trials found in the Step 1 research and uses their enrollment numbers for the target. Since no calculation stands behind that figure, Claude must add a prominent disclaimer:

"Sample size calculation could not be performed. Enrollment target based on similar trials: [NCT numbers]. Requires biostatistician review and validation."

The placeholder is filled with the NCT numbers that identify those trials. The writer gets a provisional target, labeled as one that a biostatistician must review and validate.